**`search_published_articles` and `search_biorxiv_publications`**

`search_published_articles`, a tool of Claude's bioRxiv connector, tracks preprints that have moved on to peer-reviewed publication. It returns the original preprint DOI, the published journal DOI and publication dates, which supports analysis of preprint-to-publication timelines. `search_biorxiv_publications` offers simplified tracking of publication outcomes specific to bioRxiv, and it excludes medRxiv.